**Q: Once I've sent the cancel notification for an MCP task, I can stop polling and mark it dead, yes?**

Keep polling. Model Context Protocol proposal SEP-1686 (Tasks, created 2025-10-20) notes that notifications provide no confirmation of receipt, so sending `notifications/cancelled` does not tell you that anything stopped. Requestors, the parties that sent the task-augmented request, SHOULD continue to poll with `tasks/get` afterward to confirm that the task has transitioned to the `cancelled` status. If the task does not transition within a reasonable timeframe, the requestor MAY assume the cancellation was not processed. SEP-1686 is a historical record of the experimental tasks feature in the `2025-11-25` specification; the draft specification moves tasks into the `io.modelcontextprotocol/tasks` extension (SEP-2663).